Priya started a refactor in a cloud session and wanted to continue it in her terminal. She ran `claude --teleport <session-id>` with her session's ID, and Claude Code printed this and exited with code 1:

```text
Failed to fetch session from Sessions API: Failed to fetch session logs
```

Claude Code did locate the cloud session. What failed was reading the conversation history from Anthropic's servers, and for that reason it left the session unopened. The same message can follow `/teleport` or picking the session from the `/tasks` list. Priya should run the identical teleport once more and report the problem if it fails the same way. Versions before v2.1.296 could open the session with an empty conversation after such a failure instead of printing this message.